**A tool result the client never sent**

If a result shows up for a custom tool call in a Managed Agents session and the client did not send it, the server has ended that call on its own, as it may do at an interrupt. The result is found on the thread that made the call and refers to the same event id. From then on, the client of the beta Claude API leaves the tool unstarted or halts it mid-run, and submits no further events for the id. The id in question belongs to the `BetaManagedAgentsAgentCustomToolUseEvent` that opened the call.